Marisol runs a one-person bookkeeping practice and spends her mornings clicking between screens to keep her own business in order. She would prefer to type a plain sentence to an AI assistant and have it handle the routine work.

The Claude marketplace has a listing called Zoho Solo that addresses this. It presents the Zoho Solo MCP Server, which the listing also calls the Zoho Solo MCP connector. According to the listing, the server "lets AI assistants manage day-to-day business operations using natural language," which matches Marisol's wish to use ordinary sentences.

To set it up, she opens the listing at https://claude.com/marketplace/plugins/zohosolo and selects the "Add to Claude" link, which opens in a new tab.